A copywriter attaches a photo of a wristwatch to a generation job, then out of habit writes two sentences on its dial, strap and clasp. He assumes words and picture will reinforce each other.

The QuickDesign skill (anthropics/claude-plugins-community repository) counts that as a common mistake when working with nano-banana-2 or Seedance 2.0 R2V (reference-to-video). Describing the product in prose and also passing it as `@Image2`, the second photo given with `--reference-image`, works against the goal, because verbose prose dilutes the reference signal. The skill's instruction is to pick one: the reference carries the product, and the prose is kept for action and setting.

He cuts the description of the watch and keeps a short pointer saying it matches `@Image2` exactly. The remaining words say what the person in `@Image1` is doing and where the scene takes place.